An engineering lead choosing a model for a coding product wants to know whether other companies have stuck with one provider over time or switched. Replit, the agentic software creation platform, is an example of staying. According to Anthropic's case study, Replit landed on Claude as the underlying model for its agent in 2024 and has stayed with it across multiple generations of Anthropic models. Michele Catasta, Replit's President and Head of AI, dates the decision to a specific release: "We made the choice back when Sonnet 3.5 came out, and since then Anthropic has had the best coding models on the market." The ranking is Catasta's own claim as a customer, so the engineering lead should read it as one company's stated reason for its choice.